**Checking on an upload, a Skill, or a batch job from the browser (Claude Platform on AWS)**

After uploading a document, adding an Agent Skill, or submitting batch work on Claude Platform on AWS, a developer can inspect and manage the result at `platform.claude.com`. Access depends on IAM actions for Claude Platform on AWS, since the data for these screens moves through the AWS gateway. The Claude Console pages to open are **Files** for uploads, **Skills** for Agent Skills, and **Batches** for batch processing jobs.